A developer is testing a plant dashboard and needs to see what a stored day should look like when the machine-stoppage file never arrived. The pulse day record contract in the claude-for-manufacturing plugin (Anthropic's claude-plugins-official repository) supplies a worked YAML example with sample data for two days. One day is complete, and on the other the downtime export did not land. These are the relevant lines from the incomplete day:

```yaml
data_complete: false
gaps: ["downtime export did not land; availability, OEE and downtime not computed"]
oee: null
availability: null
performance: null
downtime_by_reason: null
downtime_minutes_total: null
uncoded_share: null
loss_usd: { scrap: 380.00, downtime: null, currency: USD }
```

The record names the missing export in `gaps` and writes null rather than 0 for each figure that was not computed. According to the contract, a reader that plots such a day as a low day has turned "we could not see it" into "it was bad."